A DNS change that points a webhook hostname at an internal, non-public address stops Claude Managed Agents notifications abruptly. When Anthropic next connects and finds a non-public IP behind the URL, it switches the endpoint off immediately instead of waiting for failures to continue over time. The field that records the cause, `disabled_reason`, then reads `auto-disabled: endpoint URL resolved to an invalid address`. This is one of three auto-disable triggers, and the Console can reverse it.